**Design direction for files that Claude creates**

Design language and quality cues in a prompt affect the files that the Claude app produces: Claude responds to them by applying sophisticated formatting, typography and visual elements. The recommended approach is to review the first output and then ask for higher quality with specific direction. For a document, that could be premium typography, sophisticated color schemes and tighter formatting. For a spreadsheet, it could be charts that visualize trends, comparison tables and callout boxes for key insights.